**Q: What can Claude do in PowerPoint?**

Claude for PowerPoint, the PowerPoint part of Anthropic's Claude for Microsoft 365, has three listed abilities. It builds slides in your template, it edits what you have selected, and it generates native charts and diagrams. For a new deck, the template support means that slides follow your slide masters, which Claude inherits. For an existing deck, you select the content that needs changing and ask Claude to edit it. Context also carries into PowerPoint from Outlook, Word, and Excel, so a deck can draw on earlier work in the same conversation.